Two jobs call the Claude Compliance API, one authenticating with a Compliance Access Key and the other with an Admin API key. In the Activity Feed, their calls are logged under a single actor type, whose fields are `api_key_id`, `user_agent` and `ip_address`. A request to the Claude API with a customer-issued API key falls under that type as well. The `actor.type` value shared by all of these is `api_actor`.